Priya, a backend developer at a logistics firm, has read that clients and servers in the Model Context Protocol (MCP) talk to each other in JSON. She sketches a server that looks up shipments, then gets stuck on a basic question: what actually carries the JSON from one program to the other?

The piece she is missing is called a transport. MCP clients and servers communicate by exchanging JSON messages, and the transport is the communication channel those messages travel over. It can be implemented in several ways, for example with HTTP requests or with WebSockets. For her shipment server, Priya therefore has two things to think about: the JSON messages that the client and server exchange, and the transport that delivers them between the two programs.